`terraform state rm` is the wrong fix when the Anthropic Terraform provider (`anthropics/anthropic`, beta) errors on service account or federation resources because its Claude API credential lacks `org:admin`. The resources may well still exist. Give the provider block that manages them a credential with the `org:admin` scope, then plan again. Any resources that really are gone show up in that plan as proposals to create them.